# Three layers of an MCP tunnel: organization, workspace, and private network

An MCP tunnel, a research preview feature of Claude Platform, carries traffic to MCP servers in a private network. Its settings sit in three layers, and knowing the layer tells you where to look for a value.

**Organization.** The quota is counted here: an organization may hold at most 10 active tunnels. Federation rules are also org-level. A federation rule belongs to Workload Identity Federation, the mechanism behind programmatic access, in which the tunnel stack (the components you run in your network) obtains its credentials automatically. Because the rule is not stored on the tunnel, you find its ID (`fdrl_...`) on the **Rules** tab of the Workload identity page in the Claude Console. The rule must carry the `workspace:manage_tunnels` scope. A programmatic deployment also needs the organization ID, a UUID displayed at `platform.claude.com/settings/organization`.

**Workspace.** Each tunnel belongs to one workspace, namely the one chosen in the Console sidebar's workspace picker when the tunnel was created. The Tunnels API authorizes requests against the workspace memberships of the federation rule's service account. For a tunnel outside the organization's default workspace, that account has to be added to the workspace, and the workspace ID has to be passed at deploy time through `api.wif.workspaceId` for Helm or `ANTHROPIC_WORKSPACE_ID` for Docker Compose.

**Private network.** Under programmatic access, the stack generates the CA and the server certificate locally. Anthropic receives the CA's public certificate only, and the private key stays in your environment. Securing the private keys and renewing the server certificate ahead of its expiry remain your tasks.